Genealogy hobbyists use a family-history research agent built on Claude Opus 4.6. Its developer has a script that tries every Sonnet and Haiku model as a mid-search guide, and is puzzled that Claude Haiku 5.5 goes through while Claude Sonnet 4.6 is refused.

That result matches the pairing rules of the Claude API's advisor tool (beta, header `advisor-tool-2026-03-01`), which lets an executor model consult an advisor model while generating. An Opus 4.6 executor accepts sixteen advisors: Mythos and Fable 5.2, 5.1 and 5; Opus 5.6, 5.5, 5, 4.8, 4.7 and 4.6 (`claude-opus-4-6`); Sonnet 5.6, 5.5 and 5; and Haiku 5.5. Sonnet 4.6 is not one of them, and an invalid pair returns a `400 invalid_request_error`.

In the Messages API request, a newer Sonnet works:

```json
{
  "model": "claude-opus-4-6",
  "tools": [
    {"type": "advisor_20260301", "name": "advisor", "model": "claude-sonnet-5"}
  ]
}
```